A front-end developer has just been hired, and his new employer invites him to its Claude Team organization. He must decide whether to use only that organization or keep his personal account too. His Claude profile, created in beta on an Ultra plan, shows a dozen demos that he links from his résumé.

The choice matters for those demos. If he joins a Team or Enterprise organization and chooses to use only that organization, the artifacts on his profile come off it, their public links stop working, and he can't add them back. He would still keep his username and the profile itself.

If he keeps both accounts, nothing changes. Keeping both is the option that leaves his résumé links working.